**We have five workspaces, all under Legacy ZDR. If I adopt CMEK in one, do the other four lose zero data retention?**

They keep it. An organization on legacy zero data retention (Legacy ZDR) on Claude Platform can use customer-managed encryption keys (CMEK) in a single workspace by switching that workspace to **Standard data retention** (30 days). In your case, one workspace would retain data and hold the key, and the remaining four would stay on Legacy ZDR.

The switch is needed because CMEK and Legacy ZDR can't share a workspace. It also becomes permanent for that workspace once the key is attached: retention can't be turned off there again, and returning to no retention means creating a new workspace and moving the traffic.